A Java team runs a travel itinerary generator on Claude Models on Google Cloud (Google managed), with prompt caching for a large destination catalog. When continuing a paused itinerary, their code rebuilds the request body and raises the output limit. Extra cache writes keep appearing.

They are using Resumable Messages, a beta feature (header `resumption-2026-10-08`) that resumes a turn through further requests. On the Google managed platform, two things can cause another cache write: the order of a request's JSON fields, and a change to `max_tokens`.

That setting has different names across SDK languages:

| Language | Name |
|---|---|
| Java | `.maxTokens()` |
| PHP | `maxTokens` |
| C# and Go | `MaxTokens` |

To avoid these two triggers, the team should pass the same value to `.maxTokens()` on each resuming request and keep the JSON field order stable across the turn.